**Timeline: how Parcha arrived at its compliance research agent**

Parcha makes AI tools for customer due diligence at banks and fintechs. Anthropic's customer case study describes these stages in its adoption of the Claude Agent SDK.

**Two years on a workflow engine.** Every financial institution needs to monitor transactions and conduct customer due diligence, but each does so differently. Traditional approaches led engineers to build rigid workflows for specific customers that were nearly impossible to adapt for others. Parcha spent two years developing its own workflow engine and needed it to work more naturally and flexibly across its entire customer base.

**Selecting the Agent SDK.** After two years of building with Claude models, Parcha picked the Agent SDK on the basis of proven results and deep familiarity with its capabilities. The team cited extended reasoning capabilities and reliability as its reasons for choosing Claude, since errors in compliance applications have regulatory consequences.

**A realization from internal use.** Parcha's enterprise solution required lengthy sales cycles, deep integrations and a custom implementation for each institution. Once the team started using the Agent SDK for its own engineering workflows, it saw that the same framework could power customer-facing compliance workflows that reach analysts directly.

**A two-week build.** Parcha then developed a fully agentic open-source intelligence research product in two weeks, described as essentially "Perplexity for AML compliance" (AML is anti-money laundering). CTO Miguel Rios Berrios said: "The Agent SDK unlocked this capability—we literally would not have built this product without it." He added that it lets Parcha reach every compliance person with a solution out of the box, in the same way that coding agents put power into every engineer's hands.